# How to Run the product-legal Interview and Recheck Its Connectors

This guide covers the `cold-start-interview` skill of the `product-legal` plugin in Anthropic's repository anthropics/claude-for-legal. The skill links to your launch tracker, reads your past launch reviews and learns which risks your company blocks on.

**1. Run the interview.** Do this after a fresh install, when bringing on product counsel, or when the plugin config has unfilled placeholders.

```
/product-legal:cold-start-interview
```

**2. Repeat it if needed.** Adding the `--redo` flag interviews you again.

**3. Recheck connectors only.** After you connect or disconnect an MCP, one of the connectors through which the plugin reaches outside tools, use the other flag:

```
/product-legal:cold-start-interview --check-integrations
```

This repeats the availability check for the launch tracker, document storage and Slack. It then updates `## Available integrations` in `~/.claude/plugins/config/claude-for-legal/product-legal/CLAUDE.md`. You are not interviewed again, so the plugin notices the change without a full setup.

**4. Read the marks.** The skill gives Claude a strict rule for reporting probe results:

| Mark | Meaning |
|---|---|
| ✓ | An MCP tool call actually succeeded. |
| ⚪ | The connector is configured but untested; a one-line how-to explains how to confirm it. |

An entry in `.mcp.json` is never enough for a ✓. The skill forbids that shortcut because it misleads users into believing a connector is wired up when it is not. If you see ⚪, follow the how-to beside it.